**Two `view` calls in a row: a retry?**

*My logs show Claude's memory tool issuing `view` twice back to back. Did the first one fail?*

Compare the `path` values, because they probably differ. The memory tool's `view` command handles directories as well as files, so consecutive calls are often two separate requests. This input asks for a directory listing:

```json
{
  "command": "view",
  "path": "/memories"
}
```

This one asks for the contents of one file:

```json
{
  "command": "view",
  "path": "/memories/customer_service_guidelines.xml"
}
```

Listing first and then opening a relevant file is the sequence in Anthropic's documented example. Since the tool is client-side, your handler looks at what the path points to and returns either the listing or the file's text.